`cloudflare-worker/` is a webhook-started Claude Managed Agents self-hosted sandbox demo in Anthropic's claude-quickstarts repository, and it uses no container. A Durable Object runs the TypeScript `SessionToolRunner` over an in-memory filesystem with a stub `bash`. The README for the self-hosted sandboxes names this demo as the reference for passing one's own tools to the runner.